**Q: My understanding is that the TRES analyzer works out the report type mainly from the sheet tabs, and asks me if it can't tell. Is that right?**

Yes, on both counts. When a user uploads an XLSX export from TRES Finance, the tres-report-analyzer skill in the TRES Finance plugin for Claude Code tells Claude to identify the report first, with the tab names as the primary signal. Column headers also count: several reports share the same tabs, or have only a single `raw_data` tab, and are told apart by their columns. If the report type cannot be identified, the skill instructs Claude to tell the user so and to ask them to confirm which report it is.